**Customer-managed key: recommended, not required**

The customer-managed key is an optional workspace choice under Enterprise Frontier Safeguards (EFS), which is in beta. For a workspace that keeps its Sealed Safety Data in your own Amazon S3 bucket, Anthropic strongly recommends one but doesn't make it a requirement. It comes in addition to the KMS key that you create for the bucket itself. Before deciding, review what a customer-managed key adds beyond that bucket key.